On Claude Platform on AWS, a problem in an AWS KMS key's policy shows up as an error on the request that attaches the key to a workspace, because that is when the key is validated against the workspace. An organization's own key has to be single-Region and located in the workspace's Region. A key that lives outside the workspace's AWS account can be attached in one way only, by updating a workspace that is active. In the public beta Anthropic Terraform provider, the key's ARN goes in the `external_key_id` argument of `anthropic_beta_workspace`.